**JSON-RPC batching as a case for maturity tiers in MCP**

JSON-RPC batching entered the Model Context Protocol in revision `2025-03-26` and was gone by `2025-06-18`, with no deprecation period. A quick reversal like that would have been possible without a year of deprecation under a tiered scheme such as the Kubernetes policy, where alpha, beta and GA levels shorten the window for less mature features. This comparison was drawn in SEP-2596 (Specification Feature Lifecycle and Deprecation Policy, created 2026-04-17), which uses a uniform twelve-month floor instead and left tiers as an open question.